A subtitle-localization studio sends about 100 million input tokens and receives 20 million output tokens a month from Claude Fable 5.1, which comes to $2,000. Its developer expects a newer model to cost more and has put off looking.

Claude Fable 5.2 is cheaper. Prices per million tokens (MTok):

| | Claude Fable 5.1 | Claude Fable 5.2 |
|---|---|---|
| Input / output | $10 / $50 | $8 / $40 |
| Batch input / output | $5 / $25 | $4 / $20 |
| Cache read | $0.25 | $0.20 |

The same month on `claude-fable-5-2` costs $1,600 before caching or batch. Cache reads are 0.025x the input price on both of these models. If the studio caches its style glossary on Claude Fable 5.2, a 5-minute cache write costs $10 per MTok and a 1-hour write costs $16.